Two questions settle how to register an end customer on the Claude API. First, who is the customer? When it is a company, it gets one profile, and its staff are not registered separately. Second, what does it get from you? A company buying API access from you needs `access_type: "passthrough"`, while one using your product needs no value, because the default `application` applies. The record holding these answers is a user profile. A reseller using the Python SDK would write:

```python
profile = client.user_profiles.create(
    name="Example Corp",
    access_type="passthrough",
)
```